The `resumption` field inside `stop_details` has the type `unavailable` when a Resumable Messages (beta) response on the Claude API stops without a resumption token. This applies to stops at `max_tokens`, `server_timeout` and `pause_turn`. Names vary by SDK language. C# and Go spell the two fields `Resumption` and `StopDetails`, while Java and PHP call the containing field `stopDetails`.